The client SDKs of Claude Platform are client libraries, each one serving a programming language, and they come with reference documentation. C#, TypeScript and Python are covered, and the list continues past those three. Java, PHP, Ruby and Rust also have Anthropic SDKs that can make a Claude API request. In a Rust project, for instance, these commands add the SDK and `tokio`, which the Rust quickstart program uses:

```bash
cargo add anthropic
cargo add tokio --features macros,rt-multi-thread
```